Where can a developer run an agent session that has its deliverables graded against a rubric and keeps revising them? Three places are supported, all at the beta stage. One is the Claude API. A second is Claude Platform on AWS. The third is Claude Models on Google Cloud (Anthropic managed). The feature being offered in those three places is outcomes, part of Claude Managed Agents, which lets a developer state what "done" means and have the agent iterate toward it.